To read summary text in both kinds of thinking block that the Claude Messages API returns, reasoning blocks and progress update blocks, set `display` to `"summarized"` inside the request's `thinking` field. No beta header is involved. An application using this value can't distinguish a progress update from reasoning, because the response carries nothing that separates the two.